**Is `"type": "pdf"` the right content block for Claude?**

*I guessed at the JSON for the Messages API: a block with type `pdf` and the encoded file under it. I have the bytes in a Python variable already. What should it really look like?*

The block type is `document`, and the PDF format is declared by `media_type` inside `source`. Encode your bytes with `base64.standard_b64encode` and decode the result to a UTF-8 string for `data`:

```python
import base64

pdf_data = base64.standard_b64encode(raw_bytes).decode("utf-8")

block = {
    "type": "document",
    "source": {
        "type": "base64",
        "media_type": "application/pdf",
        "data": pdf_data,
    },
}
```

Here `raw_bytes` holds the PDF's contents. Place `block` in the user message's `content` list, followed by a text block with your question. The file must be a standard PDF without passwords or encryption.